A team that wants security checks at several stages can layer tools rather than depend on one. While Claude writes code, the security guidance plugin catches common vulnerabilities. At pull request time, Code Review (Team and Enterprise plans) examines the change. Hosted monitoring of connected repositories comes from the managed Claude Security product (Enterprise plan), and existing static analysis and dependency scanners handle CI. The deep scan in this defense-in-depth stack, run by multiple agents inside Claude Code, belongs to the Claude Security plugin.